**Q: I'm on the leadership side and don't write queries. What does Grafana's Claude-powered assistant change for someone like me, and for customers generally?**

Maurice Rochau, Senior Product Manager at Grafana Labs, said that with Grafana Assistant, "CTOs and CEOs can query their data like a seasoned SRE," meaning a Site Reliability Engineer. Anthropic's case study explained that strategic decision-makers can access insights directly, without specialized technical knowledge or hours of data analysis. For customers overall, the case study described a shift from reactive to proactive observability. Instead of manually investigating issues when they arise, teams receive analysis and recommendations that identify problems before they escalate.